Joaquín, a systems administrator, has a log review routine that sometimes needs a parsing script and occasionally needs a long table of error codes. He doesn't want his AI agent running the script or reading the table on jobs where neither is useful.

Packaging the routine as an Agent Skill suits this. A skill is a folder with a `SKILL.md` file of metadata and instructions, plus optional extras. After the agent has discovered the skill and read its instructions, it reaches the third loading stage, execution. In execution the agent follows the instructions, optionally executing bundled code or loading referenced files as needed.

Joaquín puts the parser in `scripts/` and the error code table in `references/`, then explains in `SKILL.md` when each one applies. The agent can run the parser or open the table when a particular review calls for it.